**We're staying pinned to Claude Opus 4.7 for now. How portable is it across clouds if we want to keep tuning how many tokens it spends?**

The control you mean is the effort parameter, and Claude Opus 4.7 is listed for it on every cloud platform but one. The exception is Microsoft Foundry (hosted on Azure).

That leaves Amazon Bedrock, Amazon Bedrock (bedrock-runtime), Claude Platform on AWS, both Claude Models on Google Cloud offerings and Microsoft Foundry (hosted on Anthropic). On Amazon Bedrock, where the two APIs have different effort lists, Claude Opus 4.7 appears in both the Messages API list and the Managed Agents list.

Messages API requests take the level in `output_config.effort`. Managed Agents takes `effort` on the agent's model object or in a session's model override.